A real estate agency runs its own servers and wants its iPad app to draft listing descriptions with Claude. The current plan has the server hand the API key to the app at launch, which still puts the secret on every device.

The `.proxied` auth mode of Claude for Foundation Models avoids that. In this beta Swift package for Apple's Foundation Models framework (iOS, macOS, visionOS and watchOS 27, all in beta), the app ships no key and calls a relay instead:

```swift
ClaudeLanguageModel(
  name: .sonnet5,
  auth: .proxied(headers: ["X-App-Token": "..."]),
  baseURL: URL(string: "https://api.example.com/claude")!
)
```

The relay at `baseURL` receives standard Messages API requests. It attaches the credential server-side as `Authorization: Bearer <credential>`, using either a Workload Identity Federation access token or a Developer API key, and forwards each request to `https://api.anthropic.com`.